A help-desk tool that has looked up a relevant article can pass it to the Claude API with its origin attached. In the C# SDK the origin, a title, the text and a citations setting form a `SearchResultBlockParam`, listed among the other blocks of the message. Each citation of it reports the quoted text and origin through `CitedText` and `Source` on `CitationsSearchResultLocation`, whose name has `Citations` in the plural.

```csharp
Content = new List<ContentBlockParam>
{
    new SearchResultBlockParam
    {
        Source = "https://docs.example.com/api",
        Title = "API Reference",
        Content = [new() { Text = "Pages hold up to 50 items." }],
        Citations = new() { Enabled = true },
    },
    new TextBlockParam { Text = "How many items fit on a page?" },
},
```